**Stream items that point at another event**

While reading the real-time stream of a Claude Managed Agents session, a handler can meet items whose `id` identifies some other event, namely the one they preview. Such items are not persisted events, so logic that expects a `processed_at` timestamp on everything should treat them separately. They never show up outside the stream. These live previews are named `event_start` and `event_delta`.